**Q: Example payload, please: a link opens in a background tab and focus stays put.**

With the browser use tool (`browser_toolset_20260801`) on the Claude API, return the click's acknowledgment plus a `browser_state` block that lists both tabs and names the new one in `state_changes`:

```json
{
  "type": "tool_result",
  "tool_use_id": "toolu_01EgTXj1FjE2FCTt2zNFWLao",
  "toolset_name": "browser",
  "content": [
    { "type": "text", "text": "Clicked element ref_5." },
    {
      "type": "browser_state",
      "tabs": [
        { "tab_id": "tab-1", "title": "Documentation", "url": "https://example.com/docs", "active": true },
        { "tab_id": "tab-2", "title": "Pricing", "url": "https://example.com/pricing" }
      ],
      "state_changes": [{ "type": "tab_opened", "tab_id": "tab-2" }]
    }
  ]
}
```

`"active": true` belongs on whichever tab your executor left active. Here that is still `tab-1`, even though `tab-2` is newer. Without this report, Claude would need a `list_tabs` call to discover a tab it never asked for.